**Corrupted JSON-RPC messages in a Java STDIO MCP server**

Corrupted JSON-RPC messages and a broken server are the result when a STDIO-based Model Context Protocol (MCP) server written in Java writes text to stdout, its standard output stream. A developer tracking down that failure should look for code that prints to stdout. In Java, the two calls named as off limits are `System.out.print()` and `System.out.println()`, since each one sends its text to standard output. Log messages belong in a logging library that targets stderr or files. Servers built on HTTP are exempt from this stdout rule.